**We've run JFrog for years, and I assume the JFrog plugin for Claude Code only governs artifacts. The tools the agent calls are outside its reach, correct?**

No, the plugin covers tools as well. According to its marketplace listing, the JFrog plugin ensures that the MCP tools an agent uses are controlled through the JFrog AI Catalog. The AI Catalog enforces centralized allow and block policies across all agent activity. JFrog says this gives an organization a single point of control over two things: the artifacts flowing through its pipelines and the tools its agent is allowed to use. One of the listing's sample prompts, "Which MCP am I allowed to install?", relates to this tool governance.